**Where to read more about the Java server used in Claude Code**

Two GitHub repositories are offered as further reading on Java language server support in Claude Code. One is `redhat-developer/vscode-java`, the VSCode Java Extension, which is described as using JDT.LS. The other is `eclipse-jdtls/eclipse.jdt.ls`, where the Eclipse JDT.LS language server itself is hosted. Both links, and the statement about the extension, appear under "More Information" in the README of Anthropic's jdtls-lsp plugin.